A school district's HR administrator is reworking how teacher vacancies screen applicants. Some questions are outdated, new ones are needed, and he wants to look over each vacancy and its stages first. He asks which operations are available from a conversation.

In the Teamtailor plugin for Claude, eight of the listed tools concern jobs and screening questions. Two retrieve job information: `get_job` and `get_job_pipeline`, a pipeline being the recruitment stages candidates move through. Three add content to a job: `add_job_question`, `add_job_skill_or_trait` and `add_job_interview_kit`. The remaining three handle questions on their own: `create_question`, `get_question` and `archive_question`. For his project, the two retrieval tools suit the review, `archive_question` suits the outdated items, and `create_question` and `add_job_question` suit the new ones. These match the plugin's stated ability to update postings with screening questions, required skills and traits, and interview kits.